**Q: Our app suddenly gets 400s with `agent_paused` from our self-hosted Claude Managed Agents server. What exactly is blocked, and does anything still get through?**

Someone paused an agent, which makes the server refuse new work for it. During the pause, new sessions, messages, and tool confirmations get a `400` error whose `error.details.error_code` is `agent_paused`.

The error can show up even if you aren't calling the paused agent directly. New sessions of a coordinator that lists the paused agent as a subagent are refused with the same code.

Tool results are an exception. The server still accepts them during a pause, unless the same request also has an interrupt. Check `error.details.error_code` in your client to recognize a pause.